**Same shutdown day as Claude 2.1, so same upgrade?**

*I already moved our `claude-2.1` jobs to `claude-opus-4-8`. `claude-3-sonnet-20240229` went down with them, so I was going to paste in the same ID.*

The schedule matched, but the recommendation does not. Claude Sonnet 3 (`claude-3-sonnet-20240229`) was deprecated on January 21, 2025 and retired on July 21, 2025, exactly like Claude 2 and Claude 2.1. Its recommended replacement stays in the Sonnet family:

```text
claude-3-sonnet-20240229  ->  claude-sonnet-5-5
claude-2.0                ->  claude-opus-4-8
claude-2.1                ->  claude-opus-4-8
```

Your Claude 2.1 change followed Anthropic's recommendation. For the Claude Sonnet 3 jobs, use `claude-sonnet-5-5` (Claude Sonnet 5.5). These dates apply to Anthropic-operated platforms such as the Claude API.